The administrator of a firm's portfolio data has been asked to give a valuation agent access to it. Before agreeing, she wants to know which part of the agent will hold the connection, whether it can change records, and whether it also opens files sent by outsiders.

For the Valuation Reviewer managed-agent template in Anthropic's anthropics/financial-services repository, the connection belongs to the `valuation-runner` / Orchestrator tier. That tier has a portfolio connector, and the connector is read-only. Its tools are `Read`, `Grep`, `Glob` and `Agent`; `Write` and `Edit` are not among them.

On her last question, this tier does not touch untrusted documents. The template treats valuation packages provided by general partners (GPs) as untrusted and leaves them to the `package-reader` tier. The other two tiers, `package-reader` and `publisher`, have no connectors.